**Which activity shows that someone opened a file in Claude.ai, and what IDs come with it?**

Look for `claude_file_viewed`, returned as a `ClaudeFileViewed` object by the Compliance API endpoint `GET /v1/compliance/activities`. It records that a user viewed a file in Claude.ai. The file is identified by `claude_file_id`, a required string such as "claude_file_01HX...". Three related fields are optional and may be null: `claude_artifact_id`, `claude_project_id` and `filename`. Key your processing on `claude_file_id`, since the other three can be missing. A file downloaded by its file ID is also recorded under this activity type. To fetch only these events, pass `claude_file_viewed` in the `activity_types[]` query parameter.